**`idle.stop_details` next to `idle.stop_reason` (Managed Agents, Rust SDK)**

`stop_details` and `stop_reason` are two fields of the `SessionStatusIdle` event in Claude Managed Agents (beta). `stop_details` is optional and shows whether the session stopped early, a refusal being one example, with `details.kind()` telling which kind. `stop_reason.kind()` gives the stop reason for the same idle event. A Rust handler can read both.

```rust
// Event = BetaManagedAgentsStreamSessionEvents
Event::SessionStatusIdle(idle) => {
    if let Some(details) = &idle.stop_details {
        eprintln!("Stopped early: {}", details.kind());
    }
    println!("Stop reason: {}", idle.stop_reason.kind());
}
```